**Why a viewer can't see attachments in a shared Claude thread**

Someone who opens a link to another person's Claude project thread will be able to read the thread but won't see its attachments. Opening the link also requires being signed in, and reading is the only thing the viewer is allowed to do. These are the terms of "Share project threads by link," the beta for threads in personal projects that Claude's changelog listed on November 13, 2026, for Pro and Max plans.